A screenwriting-feedback app runs five separate passes over each script: pacing, dialogue, structure, character arcs and formatting. Its developer packs the whole PDF into all five Claude Messages API requests, so the same bytes travel five times.

Claude Platform's Files API removes the repetition. The script is uploaded a single time, and every later request names it by `file_id`, the identifier that the upload returns, inside a content block:

```typescript
{
  type: "document",
  source: { type: "file", file_id: uploaded.id },
}
```

Here `uploaded` is the object returned by `client.files.upload` in the TypeScript SDK, version 0.119.0 or later, with no beta header. The upload is free, but the script's content is billed as input tokens when a message uses it. The Files API is not available on Amazon Bedrock or Google Vertex AI.